**Could our beta tester just raise their cap for our app to $200 so we can finish load testing this week?**

They can't while your app isn't live. In linked billing (Claude Platform OAuth, beta), where your app's Claude API requests are charged to a customer's organization, the customer sets a spend cap for your app under Linked platforms in the Claude Console. Until the app is live, $50 USD is the highest that cap can go. Once requests are refused at $50 USD with 402 `linked_organization_spend_limit_reached`, the refusal lasts until the next month begins, counted in UTC. Sending the same request again doesn't help while that cause lasts.